Priya leads a mobile team that has built four Claude Code plugins, and she hands them around as zip files in chat. She wants one catalog that lists them all under the team's name.

A Claude Code plugin marketplace does this job, and a single file defines it: `marketplace.json`. The file holds the marketplace's name, its owner, and one entry per plugin. Priya starts with the three required keys:

```json
{
  "name": "mobile-tools",
  "owner": { "name": "Priya Nair" },
  "plugins": []
}
```

She then adds four objects to the `plugins` array. Each object needs a `name` and a `source`, which tells Claude Code where to fetch that plugin. She saves the file at `.claude-plugin/marketplace.json` in the marketplace's directory. Teammates type the marketplace name after `@` in a plugin id when they install, following the pattern `my-plugin@my-marketplace`.